Two developers at an insurance software firm report the same message in Claude Desktop: `Your organization allows SSH sessions only on Linux hosts it has set up for Claude.` Tomás tried to reach a Windows test machine. Aisha is puzzled, because her server does run Linux.

The message appears for SSH remote sessions on devices with `sshHostProgramsPreinstalled` on, and the two cases have different fixes.

Tomás needs another host. The administrator points him to a Linux host where the organization preinstalled the programs, meaning Claude Code and the SSH helper (the remote server).

Aisha's host already runs Linux, so the administrator looks at her account there. She set PowerShell as her login shell months ago. The fix is to change the SSH user's login shell from PowerShell to another shell.